At a museum's digital team, Ines has chosen one model for her main work in Claude Code on Amazon Bedrock. She worries that behind-the-scenes jobs, such as titling her sessions, might call some other model she never picked.

Those jobs are background tasks, and they follow her selection. When she selects a primary model with the `--model` flag, the `ANTHROPIC_MODEL` environment variable, or the `model` setting, background tasks use that same model. For example:

```bash
export ANTHROPIC_MODEL='us.anthropic.claude-sonnet-4-6'
```

Here both her conversation and session title generation run on Sonnet 4.6. `ANTHROPIC_DEFAULT_MODEL` has the same effect under one condition: background tasks use the model set there when Claude Code starts the session on that model. To move background tasks to Haiku, Ines sets `ANTHROPIC_DEFAULT_HAIKU_MODEL` to a model ID that her account has available.